**While debugging, I logged a resumption token hoping to see where Claude left off. Is there a format I should be parsing?**

There is nothing for you to parse. The token that the Resumable Messages beta returns for a paused turn is opaque, and whoever holds it can't read the output in it. Its use is to go back to the API, along with the complete blocks, so Claude continues from where it stopped.

To see the unfinished output, look elsewhere in the response. When a response stops inside a block, `content` omits that block, and you can read it from `incomplete_content` or from the block's stream events. You can show that output unless the stop is a `refusal`.